`compact-2026-01-12` is the beta name for server-side compaction on the Claude API. A request that uses it also carries a `context_management` object whose `edits` list holds an edit of type `compact_20260112`. Note the spelling difference: the beta uses hyphens, and the edit type uses an underscore with an unbroken date. The edit has a `trigger` of type `input_tokens`, and its `value` must be at least 50,000.

```json
{"edits": [{"type": "compact_20260112", "trigger": {"type": "input_tokens", "value": 100000}}]}
```